**Telling a credential ID from a vault ID in Managed Agents**

An identifier such as `vcrd_011CZkZEMt8gZan2iYPQfSkw` refers to a single credential, since credential IDs in the Claude API's Managed Agents beta carry the `vcrd_` prefix. A value such as `vlt_011CZkZDLs7fYzm1hXNPeRjv` is an example of a vault ID, pointing to the vault that holds the credential. Both appear together when a credential is created: the first in the `id` field and the second in `vault_id`. The object that carries them is returned by Create a Credential (`POST /v1/vaults/{vault_id}/credentials`) and is marked `"type": "vault_credential"`.